One user message can move through several attempts before Claude's answer comes back, when your code manages a message thread itself (beta `message-threads-2026-08-12`, which lets the Claude Messages API hold a conversation briefly). The smallest form goes first: continuing the thread, possible only with threading on and an earlier response id saved. Without a reply from that, and while threading is still on, the full conversation goes into a newly created thread. Last comes an ordinary request with no `thread` field. In Python, the condition `reply is None` guards the second and third attempts inside the `send()` function.